**Looking up spend limit increase requests in Python**

Requests to raise a spend limit are served from /v1/organizations/spend_limit_increase_requests, a path directly below /v1/organizations and outside /spend_limits. A GET there lists them as `SyncPageCursor[BetaSpendLimitIncreaseRequest]`; appending /{spend_limit_increase_request_id} fetches a single `BetaSpendLimitIncreaseRequest`. The Anthropic Python SDK arranges the names differently from the URL, placing the beta methods `list` and `retrieve` on `client.beta.organization.spend_limits.increase_requests`.

```python
one = client.beta.organization.spend_limits.increase_requests.retrieve(
    spend_limit_increase_request_id
)
page = client.beta.organization.spend_limits.increase_requests.list(**params)
```